The `Anthropic-Allowed-Tenant-Ids` header, which an agency's proxy adds to enforce tenant restrictions, is evaluated by Claude for Government on each request. Claude for Government takes the authenticated user's tenant and compares it with the tenant IDs that the header lists. If the header is present and the user's tenant isn't among them, the request is refused. If the header is absent, no restriction applies.